**`run-every-commit`**

`run-every-commit` is an optional input of the claude-code-security-review GitHub Action, with the default `false`. When enabled, it runs Claude Code on every commit and skips the cache check. The README attaches a warning to it: the setting may increase false positives on PRs with many commits.

```yaml
      - uses: anthropics/claude-code-security-review@main
        with:
          claude-api-key: ${{ secrets.CLAUDE_API_KEY }}
          run-every-commit: true
```